**Deciding whether to install Token Weather**

Token Weather is a Claude Code plugin with a hooks module (a "mod") that shows how full the context window is, using a weather icon and word in the band above the prompt. It lives in the `claude-code/mods` folder of anthropics/claude-code-playground. These questions help settle whether it fits a given setup.

**Is official support required?** Token Weather is shared as-is as part of claude-code-playground. It is not an official Anthropic product, and no support or maintenance is implied. Anyone who needs a maintained tool should weigh that first.

**Does it bring in other packages?** No. Its dependency table lists none, and it has no third-party notices. It also needs no environment variables or configuration.

**Is another plugin already using the space above the prompt?** The mod draws through the `ui.render` hook with `{component: "AbovePrompt"}`. Its README warns that a session has only one such band, so any other plugin that draws `AbovePrompt` will compete with Token Weather for it.

**How large is the model's window?** The forecast stays at ☀ Clear while use is under 25%, which on a 1M-token window means under 250k tokens. Everyday work on such a window leaves the icon at ☀ for a long stretch, and the README calls that result accurate. The mod's test runs used Claude Haiku 4.5 because its 200k window shows the forecast change within a few turns.

**Is the environment compatible?** The mod needs Claude Code 2.1.287 or later, where mods load by default, and a terminal, since `AbovePrompt` is drawn on the terminal surface only.